**Q: What happens in the privacy-legal onboarding if what I say about our DPA terms doesn't match our own template?**

The mismatch is meant to be raised with you. The cold-start-interview skill in Anthropic's privacy-legal plugin (claude-for-legal repository) tells Claude to map every term of your data processing agreement (DPA) template to the answers you gave in the interview, and it treats the deltas, meaning the differences between the two, as worth asking about.

The skill's own example concerns breach notification: "you said 72-hour breach notification but your template says 'without undue delay' — which is the real position?" The difference comes to you as a question. Getting the positions right matters because the `/dpa-review` skill redlines inbound DPAs against them.